Fatima leads a platform team and keeps a log of the shell commands Claude Code runs, using a `PreToolUse` hook. Comparing the log with a teammate's session, she notices that the commands a skill ran at startup to collect branch information never appear.

Those were injected commands: shell commands written in a skill as `` !`<command>` ``, which Claude Code executes as the skill loads so that Claude receives their output. `PreToolUse` hooks don't fire for injected commands that run at that stage, which explains the gap.

The hook meant for this job is `PreSkillShellCommand`. It lets her log or block the injected commands that pass the permission check Claude Code applies to each one first. Fatima keeps her `PreToolUse` hook and adds a `PreSkillShellCommand` hook to cover commands that run during skill loading.